**Q: Will the cowork-plugin-customizer skill have Claude list every connector option and ask me to pick, even if it already learned earlier which tool we use?**

No. The MCP workflow of the cowork-plugin-customizer skill in Anthropic's anthropics/knowledge-work-plugins repository branches on that point. If an earlier phase already revealed your tool, Claude is told to search for that specific tool to get its `url` (the MCP endpoint URL) and skip to step 5, the connect step.

The list-and-ask path applies when the tool isn't known yet. In that case Claude is told to call `search_mcp_registry`, which searches the MCP directory, with the keywords mapped to the tool's category, then show all results and ask which one you use.